Aiera, LSEG, PitchBook, Chronograph, Egnyte and Box each have an MCP connector in Anthropic's anthropics/financial-services repository, which wires Claude to the provider's data at these URLs:

- Aiera: `https://mcp-pub.aiera.com`
- LSEG: `https://api.analytics.lseg.com/lfa/mcp`
- PitchBook: `https://premium.mcp.pitchbook.com/mcp`
- Chronograph: `https://ai.chronograph.pe/mcp`
- Egnyte: `https://mcp-server.egnyte.com/mcp`
- Box: `https://mcp.box.com`

The README warns that MCP access may require a subscription or API key from the provider.